**Q: I just inherited a PostHog setup and have no idea what events we track. Can the PostHog connector for Claude help me get oriented?**

According to its Claude marketplace listing, the PostHog connector offers three things suited to that. First, you can browse event and property definitions, which the listing presents as a way to understand your data model. Second, you can search across all PostHog entities. Third, you can look up PostHog docs, which the listing describes as giving "instant context." For someone new to a setup, the event and property definitions answer the question of what is tracked, and the docs lookup covers questions about PostHog itself.